Each time an editor presses the "deep check" button in a manuscript-continuity tool, the backend rewrites the opening instructions of a very long conversation. The developer dislikes touching the start of the prompt, since that is the part being cached.

Claude Platform's orchestration mode example avoids the rewrite. An orchestration mode is a session-level switch for fanning work out to parallel subagents, and it is turned on and off by mid-conversation system messages: system instructions added partway through a conversation. One announces that the mode is active, and another announces the exit. The top-level `system` field stays identical throughout, so the cached prefix remains intact.

Before adopting this design, the developer confirms that the chosen model and platform support mid-conversation system messages, because the switch depends on them.